**Q: I deployed our Claude Desktop policy while preparing computers for Cowork under the HIPAA configuration, and now a member gets "Sign-in is blocked by this device’s configuration". Is their account the problem?**

The policy is the problem. That message means Claude Desktop can't read the `forceLoginOrgUUID` value in the Claude Desktop policy, the key that names your organization. Fix it in three steps:

1. Correct the `forceLoginOrgUUID` value.
2. Deploy the policy again.
3. Restart Claude Desktop.

An account problem produces different wording. When a member signs in with an account outside the organization that `forceLoginOrgUUID` names, Claude Desktop shows "This account is not approved by your enterprise admin".